Staff at a courier cooperative have been clearing a retired dispatch workspace by hand, asking colleagues to hunt down their conversations. The developer wants to script it. The workspace is a classic project on Claude Enterprise, and the Compliance API refuses to delete it with 409 while chats are attached.

The sequence has four steps:

1. Get user IDs from List organization users.
2. List the project's chats. The `project_ids[]` filter requires at least one `user_ids[]` value:
   `GET /v1/compliance/apps/chats?user_ids[]={user_id}&project_ids[]={project_id}`
3. Remove each chat with `DELETE /v1/compliance/apps/chats/{claude_chat_id}`, or move it out of the project in claude.ai.
4. Retry Delete project.

Deleting a chat is permanent and takes its messages and attached files too, so chats worth keeping should be moved instead. The Compliance Access Key needs `read:compliance_user_data` for listing chats and `delete:compliance_user_data` for the deletes.